**Monthly limit for a Claude Console Workspace**

Monthly limit is the spend limit setting for an individual Workspace in the Claude Console. To set it, select the Workspace on the Workspaces page (platform.claude.com/settings/workspaces), click "Spend limits" in the panel that opens, and select "Change limit" under Monthly limit. The value can only be lower than the organization's limit. If it is unset, it defaults to the organization's limit. The default Workspace cannot be given a spend limit.